A scheduled task that used to run on someone's computer may have stopped because it was set up in Dispatch. Anthropic's Claude changelog entry of December 11, 2026 states that such tasks no longer run there, and that sending Dispatch messages is no longer possible either. Both changes follow from the retirement of Dispatch in Claude Cowork.